`items` is the result list of the `anthropic_workspace_rate_limits` data source in the Anthropic Terraform provider. Each entry carries five read-only attributes. `group` is the rate-limit group to which the limits apply, and `limits` holds the workspace's limiter values for that group. `models` lists model names. `rate_limit_id` is the `id` of the organization's RateLimit entry that this entry applies to, and `workspace_id` is the ID of the workspace it applies to.